**Organization settings > Tunnels**, at claude.ai/admin-settings/tunnels, is where an MCP tunnel migration in Claude Enterprise begins. The tunnel's page there shows its starting point, meaning what the tunnel runs now. That starting point determines the steps for reaching the current release, and steps chosen for the wrong one can cut the tunnel off. A tunnel needs migrating in two cases: it doesn't run one of the supported releases, or it needs a later release than the one it has.